**Making a folder available to Remote Control**

Claude Code Remote Control can start a new session on your computer from a phone or browser, once a folder on that computer is available. In a terminal, run this in the folder and leave it running:

```bash
claude remote-control
```

In the Claude Desktop app, set the Remote Control dropdown to **Continue and start new sessions** or **Only start new sessions** and leave the app open. Use the terminal if the dropdown isn't shown. A folder missing from the **Folders** list in Desktop's settings can be added, but add it only if you trust it, since Desktop marks an added folder as trusted.